**A cloud session is stuck and there's nothing to click**

Elena left a Claude Code cloud session working on her documentation site. The task is now waiting on a connected server that wants input from her, yet she finds no form or link at claude.ai/code or in the Desktop app's **Code** tab.

The wait is a Model Context Protocol (MCP) elicitation request, in which a server asks the user for something mid-task, such as a value or a sign-in. In a cloud session, such a request can be answered when it appears as a card at claude.ai/code or in the **Code** tab. If no card appears in those places, the request can't be answered there.

What Elena can do is end the turn. Because this is her own session, she clicks the stop button.